Server-side fallback draws on a separate rate limit for each model involved. This Claude Messages API feature, currently in beta, retries a refused request on a fallback model, and every attempt counts against the limits of the model that makes it. When the fallback model has no room left, the app receives the refusal. A team should therefore size the fallback model's limits to match the number of refusals that it expects.